Sensitive files on a user's machine should not be opened by accident when Claude works through a Model Context Protocol (MCP) server. Limiting the server to a set of approved files and folders reduces that risk, and MCP provides this limit through roots. For the safeguard to be real, the server's code has to verify each requested path against the roots before touching a file, because the MCP SDK does no such verification automatically.